**I set `disableDesktopLocalSessions` to `false` in the admin console, yet local sessions in Claude Desktop are still off. Shouldn't `false` win?**

No, `true` wins. In Claude Desktop v3.1623.0 or later, `disableDesktopLocalSessions` (turns off local sessions) and `disableSshSavedPasswords` (turns off saved SSH passwords) take effect when they're `true` on the computer, or in server-managed settings once Desktop has fetched them, even when the other source says `false`. To loosen either key, remove `true` wherever you set it, including Claude Code's MDM policy or managed settings file on the computer.

To enforce them reliably, set the JSON boolean `true` in server-managed settings and on each computer, so the key still applies while Desktop has only one source:

```json
{
  "disableDesktopLocalSessions": true,
  "disableSshSavedPasswords": true
}
```